An enablement lead with admin rights types: "How did the BDR team do on the renewal play, and what about Jordan?" That sentence holds three names, and Claude needs to match each to something in Common Room.

The manager-report skill in the Common Room plugin, part of Anthropic's knowledge-work-plugins repository, gives a method for each kind:

- For a team, Claude lists Personas and matches the name, allowing abbreviations, so "BDR" matches "Business Development Representative".
- For a rep, Claude runs `groupBy: ["rep"]` on the team and reads `repId`.
- For a play, Claude lists objectType `Segment` with a `stringFilter` on `segmentName` using `like`.

Plays need extra care because near-duplicate names are common. If several segments match "renewal", Claude is told to ask which one she means or to say which one it used.